Kwame, a hobbyist running a book club's meeting bot, opens a Zoom header file and finds several classes. He cannot tell which one to build on and which one to call.

The names tell him, according to the Zoom plugin's Windows Meeting SDK guide in anthropics/knowledge-work-plugins. In a Zoom Windows Meeting SDK feature header, `I[Feature]Event` or `I[Feature]CtrlEvent` holds the callbacks, and `I[Feature]Controller` holds the actions and queries. For audio, the pair is `IMeetingAudioCtrlEvent` and `IMeetingAudioController`.

Kwame's listener class inherits from the event interface:

```cpp
class MyAudioListener : public IMeetingAudioCtrlEvent {
    void onUserAudioStatusChange(IList<IUserAudioStatus*>* lstAudioStatusChange) override {
        // React to audio events
    }
    // ... implement all pure virtual methods
};
```

It must implement all of that interface's pure virtual methods, the ones declared with `= 0`. The guide also advises adding logging so that he can see when events fire.